# Glossary: terms for a Claude API agent that thinks across tool calls

**Turn.** Everything Claude does in reply to one user question. With tools, a turn can take several API requests, such as one per lookup plus one for the answer. Cost per turn is therefore a sum over requests, restarted from zero for each new question.

**Summarized thinking.** The readable text in thinking blocks when a request sets `thinking={"type": "adaptive", "display": "summarized"}`. It describes the reasoning but says nothing reliable about its cost. For cost, read the response's `usage` object.

**`output_tokens`.** The field `response.usage.output_tokens` in the Python SDK. It is the full output count for one request, with thinking already inside it.

**`thinking_tokens`.** The field `response.usage.output_tokens_details.thinking_tokens`. It is a share of `output_tokens`, so adding the two would count thinking twice. Read it only when `output_tokens_details` is present:

```python
output += response.usage.output_tokens
if details := response.usage.output_tokens_details:
    thinking += details.thinking_tokens
```

The same thinking appears again as input on later requests in the conversation.

**Effort.** The setting that changes how much Claude thinks under adaptive thinking. After adjusting it, compare the output and thinking totals per turn to learn what changed.

**Preserved thinking.** The binding between a thinking block and the content that precedes it. Its practical meaning for a multi-turn agent is that the conversation history is append-only. New messages go on the end, and earlier ones are left alone.

**Tool loop.** Code that sends a request, runs any tools Claude called, returns the results, and repeats while `stop_reason` is `"tool_use"`. Each response goes back whole, thinking blocks included.

**Tool runner.** A ready-made alternative to writing the tool loop by hand. It runs that same loop for you.